`line_items: list[LineItem]` is the Pydantic declaration that lets one structured outputs request return repeated records next to flat fields. Structured outputs make Claude's response follow a JSON schema, and in the Anthropic Python SDK the schema for an invoice can be written like this:

```python
from pydantic import BaseModel


class LineItem(BaseModel):
    description: str
    quantity: float
    unit_price: float


class Invoice(BaseModel):
    invoice_number: str
    date: str
    total_amount: float
    line_items: list[LineItem]
    customer_name: str
```

A single call to `client.messages.parse()` with `output_format=Invoice` extracts the invoice number, date, customer name and total together with the list of line items.